**`DISABLE_PROMPT_CACHING` environment variables in Claude Code**

The `DISABLE_PROMPT_CACHING` family turns off prompt caching in Claude Code when a variable is set to `1`. Doing so is occasionally useful for debugging caching behavior with a specific model or provider.

| Variable | Caching is disabled for |
| - | - |
| `DISABLE_PROMPT_CACHING` | All models |
| `DISABLE_PROMPT_CACHING_HAIKU` | The default Haiku model |
| `DISABLE_PROMPT_CACHING_SONNET` | The default Sonnet model |
| `DISABLE_PROMPT_CACHING_OPUS` | The default Opus model |
| `DISABLE_PROMPT_CACHING_FABLE` | Fable only |

```bash
export DISABLE_PROMPT_CACHING=1
```